# Exercises: predict the Plugins API response

In the Plugins API for Claude Enterprise, an installation setting controls who can use an organization-owned plugin, organization-wide or per group. Each request below is `POST /v1/organizations/plugins/{plugin_id}/installation_settings/{target}`, sent with an Enterprise Admin API key that has `write:plugins`.

1. `{target}` is `sales`, the group's display name.
2. `{target}` is an `rbac_group_` ID that does not appear in the organization's group list.
3. The plugin is owned by a member.
4. A group already holds `available`, and the body sends `available` again.
5. A group holds no setting yet, and the body sends `auto_install`.
6. Four writes for one plugin arrive at the same moment.

**Answers**

1. `400`. Two forms of target are valid: the literal `organization` and a group's `rbac_group_` ID.
2. `404`. The group has to be visible to the organization in `GET /v1/organizations/rbac_groups`, the endpoint that provides group IDs under the `read:rbac_groups` scope.
3. `404`. Member-owned plugins use shares, so installation settings do not apply to them.
4. Nothing changes, because the target already has that value.
5. The setting is created and returned. The same endpoint would change an existing value. Its body consists of the mandatory `installation_preference`, whose options are `required`, `auto_install`, `available` and `not_available`.
6. The server works through them in sequence and may answer some with `503` instead of applying them. That response includes `x-should-retry: true`, and the write can be sent again safely after a second or two. The better pattern is to send one plugin's writes one at a time.